Subtracting one timestamp from another, the developer of a food-truck locator chatbot on the Claude API names the result "time since a person read it". The calculation runs over every record Anthropic sends about viewed or kept messages.

These are Access Transparency events on the Compliance API Activity Feed, and `accessed_at` depends on the event type. On `anthropic_access`, it is the time of the human access. On `cmek_preserve`, written when content is preserved beyond the standard retention window, it is the time the content was preserved. `created_at` is when Anthropic recorded the event. An excerpt of a preservation event:

```json
{
  "type": "cmek_preserve",
  "created_at": "2026-07-02T09:41:53.204118Z",
  "accessed_at": "2026-07-02T09:41:50.118764Z"
}
```

Here the content was preserved at 09:41:50 and the event was recorded about three seconds later. The developer's code should check `type` before calling `accessed_at` a view time.